The advisor tool on Claude Platform pairs an executor model with an advisor model. Claude Fable 5.2 (`claude-fable-5-2`) and Claude Mythos 5.2 (`claude-mythos-5-2`) limit that pairing when they act as the executor. In that role they accept only Claude Fable 5.2 or Claude Mythos 5.2 as the advisor, and any other advisor returns a 400 error. The restriction is a change from Claude Fable 5.1 that can break existing code.